# How to confirm that the Claude Code background service uses your launcher

Claude Code can start its processes through a launcher, an executable named by the `CLAUDE_CODE_PROCESS_WRAPPER` environment variable. The background service is the process that hosts background sessions. Follow these steps after you add or change a launcher.

1. **Check the launcher's ending.** Its final action has to be `exec "$@"`, which replaces the launcher with Claude Code:

   ```sh
   #!/bin/sh
   exec "$@"
   ```

2. **Set the value.** Put the launcher's absolute path in the `env` block of your Claude Code settings, and make sure the file is executable.

3. **Compare configured and running state.** In Claude Code, run `/status` and find the Self-exec entry. It displays the resolved launch command, and it warns if the background service currently running doesn't match. From a shell you can run this instead:

   ```sh
   claude daemon status
   ```

4. **Restart the service.** Once the value is right, stop the running service so that the next dispatch starts a wrapped one:

   ```sh
   claude daemon stop --any
   ```

5. **Dispatch a session and read the result.** Two messages point back to the launcher:

   * A row in agent view saying the launcher `must exec, not daemonize` means the launcher started but exited without replacing itself with Claude Code, which fails the session it was starting. Whatever the launcher printed follows the message, so read that output and return to step 1.
   * `Couldn't reach the background service (...)` with a launcher problem in the parentheses means the session couldn't start or reach the service because of the launcher. Fix what the reason names, then repeat steps 3 and 4.